The first validation command in the Zoom plugin's REST API runbook (Anthropic's knowledge-work-plugins repository) fetches an access token for the S2S OAuth flow. It POSTs to Zoom's token URL with a Basic authorization header made from the base64 of the client ID and secret joined by a colon, a form-urlencoded content type, and the `account_credentials` grant with the account ID.

```bash
curl -X POST "https://zoom.us/oauth/token" \
  -H "Authorization: Basic $(printf '%s:%s' "$ZOOM_CLIENT_ID" "$ZOOM_CLIENT_SECRET" | base64)" \
  -H "Content-Type: application/x-www-form-urlencoded" \
  -d "grant_type=account_credentials&account_id=$ZOOM_ACCOUNT_ID"
```